A hobbyist is building a mod for Claude Code, Anthropic's terminal coding tool. Her mod displays a table too wide for its container, along with log text that runs long. She wants the wide content to scroll sideways and the text to stay within bounds.

Claude Code 2.1.326 added three layout options for mods, split across two components:

| Component | Added in 2.1.326 |
|---|---|
| `Box` | `overflowX="scroll"` |
| `Text` | `maxLines` |
| `Text` | `wrap="clip"` |

For the wide table, she puts `overflowX="scroll"` on the mod's `Box`. For the log text, `maxLines` and `wrap="clip"` are the two additions to work with, and both belong on `Text`. The placement matters when writing the mod: the scroll option was added to `Box`, while the line limit and the clip value of `wrap` were added to `Text`.